An online shop written in PHP keeps the JSON descriptions of its order functions in one file and a large `switch` that dispatches Claude's calls in another. The developer would like each description to sit beside the code that it describes. The Anthropic PHP SDK's tool runner (beta), a helper that runs tools automatically when Claude calls them, organizes tools exactly that way.

Each tool is an `Anthropic\Lib\Tools\BetaRunnableTool`. Its `definition` argument holds the name, description and `input_schema` (the JSON schema of the parameters), and its `run` argument holds the closure that does the work.

```php
use Anthropic\Lib\Tools\BetaRunnableTool;

$orderStatus = new BetaRunnableTool(
    definition: [
        'name' => 'order_status',
        'description' => 'Look up the status of an order.',
        'input_schema' => [
            'type' => 'object',
            'properties' => ['order_id' => ['type' => 'string']],
            'required' => ['order_id'],
        ],
    ],
    run: fn (array $input): string => 'shipped',
);
```

The finished object goes into the runner's `tools` list.